Yuki's release pipeline finishes without errors. The npm package goes out and the login step succeeds, yet her MCP (Model Context Protocol) server's new release is not listed. Her workflow file stops right after logging in.

Authenticating and publishing are separate steps when GitHub Actions publishes to the MCP Registry (currently in preview). After the login step, the workflow has to run the `publish` command of the `mcp-publisher` tool:

```yaml
- name: Authenticate to MCP Registry
  run: ./mcp-publisher login github-oidc

- name: Publish server to MCP Registry
  run: ./mcp-publisher publish
```

Yuki adds the second step at the end of `.github/workflows/publish-mcp.yml`. The command `./mcp-publisher publish` is identical in the example workflow that logs in with OIDC, as above, and in the one that logs in with `./mcp-publisher login github --token`.